**Daily Security posture check: start condition and sequence**

Each run of this Compliance API check starts once the day's daily re-read has completed, so late activities are already stored. Six steps follow:

1. Call List organizations to get each linked organization's `uuid`.
2. Call the Security posture endpoint once per organization.
3. Remove what the set-aside rules list.
4. Group the remaining stored attestation activities by security control and keep the newest by `created_at`.
5. Find the one decision-table row that fits each control: Match, Expected, or Look into.
6. Act on the verdicts.